Two teammates are debugging a Windows app that should save meeting video but gets nothing. One keeps asking the other to toggle her camera and rejoin, and the back-and-forth is eating the afternoon.

The Zoom plugin's raw video capture guide for the Zoom Windows Meeting SDK offers a simpler test for the case where no frames arrive: subscribe to your own video stream first. Its stated reason is that your own stream is easier to control.

In practice, the developer calls `StartRawRecording()` or `StartRawLiveStream()`, waits about 500 ms, turns on his own camera, and subscribes using his own user ID with the data type `RAW_DATA_TYPE_VIDEO`. He then watches whether `onRawDataFrameReceived()`, the callback that delivers each frame, fires. Whether the target user has video on is one of the guide's checklist items, and with his own stream he controls it directly.